**List Academy Enrollments with curl**

The Claude API's List Academy Enrollments endpoint reports members' progress in Claude Academy courses, and curl calls it like this:

```bash
curl https://api.anthropic.com/v1/organizations/academy/enrollments \
    -H 'anthropic-version: 2026-10-21' \
    -H "Authorization: Bearer $ANTHROPIC_API_KEY"
```

The value in `ANTHROPIC_API_KEY` must be an Admin API key with the `read:academy` scope. The call works for Claude Enterprise organizations only, so Claude Platform (Claude Console) organizations and organizations with HIPAA readiness enabled cannot use it.